`claude --plugin-dir ./my-plugin` starts a Claude Code session with the plugin in `./my-plugin` loaded for that session only, which is how you test a plugin migrated from a project's `.claude/` directory.

```bash
claude --plugin-dir ./my-plugin
```

Check every component by its new name. A skill formerly invoked as `/deploy` runs as `/my-plugin:deploy`. For an agent once called `reviewer`, ask Claude to use the `my-plugin:reviewer` agent. Hooks are tested differently: trigger the event that each hook matches.